**`toolPolicy` blocks for the remote Microsoft 365 connector**

`toolPolicy` is a field of the `m365` entry in `managedMcpServers`, part of the managed configuration of Claude Desktop on 3P. Setting a write tool to `"blocked"` there blocks it on devices that receive the entry:

```json
"toolPolicy": {
  "outlook_send_mail": "blocked"
}
```

Every write tool needs its own line, and Anthropic's Microsoft 365 connector security guide lists each tool's name with the scope it needs. The block leaves the scopes approved in Microsoft Entra unchanged. A user who moves to a device without the block can still take write actions, so an Entra control must also limit the account.